Sorting connector usage by `write_call_count`, `read_call_count` or `unclassified_call_count` works only when every requested day is 2026-05-29 or later; an earlier day brings a 400. The other two sort fields on the Claude API's Get Connector Usage endpoint (Claude Enterprise plan, `read:analytics` key) are `distinct_user_count` and the default, `connector_name`, and anything outside these five is rejected with 400. The field name goes in the `order_by` parameter.

```
GET /v1/organizations/analytics/connectors?date=2026-03-15&order_by=distinct_user_count
```